The claims `actor_sub` and `actor_iss` describe the caller that created a session, not an approver. In the agent token of a tool call from self-hosted Claude Managed Agents, `actor_sub` is that caller's subject. `actor_iss` is the `issuer_url` of the `auth.issuers` entry that the caller signed in through. A receiver can't conclude from either claim that the caller approved the call. The server adds both according to `agent_identity.actor.enabled`, whose default is `true`.